**Q: For a unit test, I need to mock what the Claude API returns when one message switches effort in a no-thinking conversation. What does the response say?**

Mock a 400 status with error type `invalid_request_error` and this message template:

```text
messages.{i}: output_config.effort '{level}' differs from the '{current}' in effect before it; effort cannot change when thinking is disabled on this model. Use effort '{current}', or enable thinking.
```

The trigger is a per-message effort change that sets a different level while thinking is off. `{level}` is the new effort and `{current}` is the one that applied earlier. "Disabled" in the message covers both the `"disabled"` type and `"between_tools"`, the value that Claude Sonnet 5.5 takes. Your recovery path should either remove the change or use adaptive thinking (no `thinking` parameter, or `{"type": "adaptive"}`).